Enterprise Frontier Safeguards (EFS), a beta offering, splits safety work between Anthropic's systems and your staff. Automated safety monitoring, which looks for patterns of misuse across many requests, analyzes data stored in your cloud account. People at your organization then review any findings. Anthropic Human Review, in which a small, specialized Anthropic team can look at those findings, is always off under EFS.